`Content-Disposition`, `Content-Type`, `Content-MD5`, and `Transfer-Encoding` are the headers on a Compliance API file content response for Claude Enterprise, which is a chunked binary stream. The first has the form `attachment; filename*=utf-8''<percent-encoded filename>`, the RFC 5987 extended form, for every file name and not only non-ASCII ones. `Content-Type` is the MIME type recorded for the stored content and, for extracted text, can still name the original format. `Content-MD5` is the base64-encoded MD5 of the served bytes (RFC 1864). `Transfer-Encoding: chunked` is always set.